**I figured the promptable label was only for companies that design the assistant themselves. If our customers supply all the prompts and instructions, are we outside it?**

You're inside it. Claude Platform classifies an offering as promptable or non-promptable by what its end customers can do, and handing them control of the prompts or instructions makes it promptable. Two typical offerings show this. With a model gateway or resold API access, end customers send their own prompts and get Claude's responses passed through to them. With an agent or app builder, end customers write instructions for agents of their own and get back whatever those agents produce. Both are promptable offerings.